# Code review: a task polling loop modeled on MCP SEP-1686

This review compares a TypeScript polling helper with the non-normative pseudocode in SEP-1686, the Model Context Protocol proposal created on 2025-10-20. That pseudocode was written against the v1 SDKs, and the proposal is a historical record of the experimental tasks feature in the `2025-11-25` specification. A task tracks a request by task ID; the requestor sends the request and the receiver carries it out.

Submitted code:

```typescript
let task: Task;
do {
  task = await this.protocol.getTask(this.taskId);
} while (!task.isTerminal());
return await this.protocol.getTaskResult(this.taskId);
```

**No pause between polls.** Receivers SHOULD monitor for suspicious patterns, and SEP-1686 lists excessive polling among them, next to many failed task lookups. The proposal's loop sleeps for the task's `pollFrequency`, falling back to a default interval.

**No status callback.** The proposal's loop passes each fetched task to `onTaskStatus`. That callback is one place to log, as requestors SHOULD log task lifecycle events for debugging and audit and SHOULD track task IDs with their associated operations. The loop body should read:

```typescript
task = await this.protocol.getTask(this.taskId);
await onTaskStatus(task);
await sleep(task.pollFrequency ?? DEFAULT_POLLING_INTERNAL);
```

**What already matches.** Looping until the task is terminal and then calling `getTaskResult` agrees with the pseudocode.

**How the loop gets started.** In the proposal's `PendingRequest` class, the `result()` method begins polling only after a `notifications/tasks/created` notification arrives for the task ID. It uses `Promise.any` to return the first success, either the direct result or the polled one. When the `onTaskStatus` listener or the task ID is missing, `result()` skips polling and blocks for the direct result.